Telling whether a Claude Managed Agents deployment is archived requires more than its status, because archived deployments still report `active`; the computed `status` is only ever `active` or `paused`. The sign of archiving is a timestamp that is null for deployments that are not archived and records the archiving time otherwise. In the public beta Anthropic Terraform provider, that timestamp is `archived_at` on the `anthropic_beta_deployment` data source.

```hcl
output "is_archived" {
  value = data.anthropic_beta_deployment.example.archived_at != null
}
```